**Why are people who already joined showing up when I list invites? I thought that call only returned outstanding ones.**

That is the expected behavior when no status filter is sent. If you omit `statuses[]`, the Claude API's List Invites endpoint (`GET /v1/organizations/invites`) returns `pending`, `accepted` and `expired` invites alike. It does not narrow the list to pending invites on its own.

Ask for pending invites explicitly when those are all you want:

```bash
curl -g "https://api.anthropic.com/v1/organizations/invites?statuses[]=pending" \
    -H 'anthropic-version: 2026-10-21' \
    -H "Authorization: Bearer $ANTHROPIC_API_KEY"
```

A script that counts outstanding invitations from an unfiltered response will overcount whenever accepted or expired invites exist, because those are in the `data` array too.